An empty object where you expected a cost code on a local Claude Code or Cowork session has several possible causes. The Claude Enterprise organization might use a customer-managed encryption key, or it might not be eligible for tags. At the session level, the most recent retained Claude API call might have carried no tags or been made inside a claude.ai project. In situations like these, the Compliance API's local session endpoints, which cover sessions on users' machines, return `"tags": {}`.